# Version reference: Chat capabilities that depend on the Claude Desktop release (3P)

Chat in Claude Desktop on third-party (3P) gives Claude a small set of tools, and several of its abilities depend on the installed version.

**19.56994.0 or later: earlier chats and tasks.** Claude can search and read the user's other chats and tasks. On older versions it can't read them. Code sessions remain unreadable from Chat on either side of this version.

**20.3155.0 or later: files on a project's page.** Users can add files to a project directly on its page. The app holds them in a folder that it creates under `~/Claude/Projects/`, and it adds that folder to the project.

**20.24353.0 or later: file placement under an allowlist.** When an administrator has set `allowedWorkspaceFolders` and the list doesn't allow the folder under `~/Claude/Projects/`, the app keeps the added files in a folder on the list.

**20.24353.0 or later: scheduled tasks.** Claude can list scheduled tasks from Chat. With the user's approval at each step, it can also create, change, run, and delete them. Before this version, Chat can't create, run, or list them.

**The filesystem limit around these features.** Reading project folders and, from 19.56994.0, earlier chats and tasks are the exceptions. Otherwise Claude can't read or write anything except the conversation's own uploads and scratch directories, its transcript and saved tool results (read-only), the memory that it uses, and live artifacts, designs, and slide decks. Claude can alter that last group only with its artifact tools.